**What exactly is lost if I disconnect our Slack workspace from Claude? I'd like to be able to reconnect later.**

Reconnecting is possible, but the data won't survive. When you disconnect a workspace from Claude Tag at `claude.ai/admin-settings/claude-tag`, Anthropic deletes that workspace's sessions and transcripts, memory, routines and artifacts, scopes (the workspace and channel entries that hold Claude's settings), and members' account links. The app itself stays installed in Slack, so a workspace admin can pair the workspace again.

Slack Enterprise Grid changes one item on that list. Members' account links stay as long as another workspace in that Grid, or the Grid itself, is still connected to your Claude organization.